An agent whose system prompt describes memory stores that were never downloaded may be running on a self-hosted Claude Managed Agents worker (beta) with memory support turned off. Such a worker still runs the session, but it skips both downloading and syncing, which is why the setting belongs only on workers serving sessions without stores. Check the `EnvironmentWorker` sync interval: `memory_sync_interval` set to `None` in Python, `memorySyncIntervalMs` set to `null` in TypeScript, or `MemorySyncInterval` set to `-1` in Go disables memory.